**Three calls were listed at `requires_action`, I answered one, and the thread went `running`. Later it resumed with nothing from me. Bug? (Managed Agents, async tools.)**

Both are expected. In a Claude Managed Agents (beta) session with async tools, `requires_action` doesn't mean that nothing runs until every call has an answer. A thread can go `running` after only some of your answers, or with no input from you at all.

The remaining calls still need answers, and you can send those while the session is `running`. Remove any logic that assumes the thread stays put until the last answer. If you count on a pending approval to hold back an action, keep in mind that a call waiting on you doesn't stop the agent's other work.